**The Bash sub-tool and the blocks it leaves in a Skills response**

The Bash sub-tool is the part of the Claude API code execution tool through which an Agent Skill's code is run. That detail determines where generated files are reported in a Messages API response. The content blocks to search for have the type `bash_code_execution_tool_result`, and each generated file appears inside such a block as a `bash_code_execution_output` item. A Python filter over a `response` from `client.messages.create` begins with this check:

```python
for block in response.content:
    if block.type == "bash_code_execution_tool_result":
        ...
```